How long may Claude wait on a single tool call to an MCP server behind a Claude Enterprise MCP tunnel? The call can run for 240 seconds at most, so a data export that takes five minutes doesn't fit into one call. The ceiling is known as the call length limit, and it comes under the size and timeout limits for connectors.